**How to ask Claude about your meetings with the Circleback plugin**

The Circleback plugin for Claude Code is used through ordinary questions. The connection comes first, and the questions follow.

**Step 1: Get connected.** The plugin links to a hosted MCP (Model Context Protocol) server from Circleback, and it authenticates with OAuth. Circleback's marketplace listing describes that OAuth authentication as secure. The listing's usage instructions apply once this connection is in place.

**Step 2: Decide what you need.** With the plugin you can do four things without leaving your development workflow:

- Access meeting transcripts.
- Search through emails.
- Look up calendar events.
- Find information about people and companies you have interacted with.

**Step 3: Ask Claude in natural language.** Phrase the request as a plain question or instruction about your meeting data. The listing offers these prompts to try:

- "What did we discuss in last week's product meeting?"
- "Find all meetings with the engineering team this month"
- "What action items came out of my call with [client name]?"
- "Search my emails for discussions about the API integration project"

In the third prompt, the bracketed text is a placeholder for the name of the client you spoke with. Each example narrows its request in some way: by a time period, a team, a client or a project.